A ski resort's snow-report agent on Claude Opus 5.6 queries one lift station after another. The developer added a one-turn hint about reporting depths in centimeters after the first tool results and assumed it would last until a person typed again.

It lasts a shorter time than that. The hint is a turn-scoped system message in the Claude Messages API: `role: "system"` with `"clear_at": "next_user_message"`, in beta under the header `mid-conversation-system-clear-at-2026-08-21`. Its text reaches the model only until a later `user` message appears, and tool results are delivered in `user` messages. A message like this one clears the hint, although no human wrote it:

```json
{
  "role": "user",
  "content": [{ "type": "tool_result", "tool_use_id": "toolu_02", "content": "Depth: 85" }]
}
```

Every round of results therefore ends the earlier reminders. To keep the hint in view, append it again after each `tool_result` message.